Rubrik Code Guardian is an AI code security service powered by Claude. Its users are security and engineering teams, who turn to it to find the vulnerabilities that attackers would actually exploit. The product's Claude Marketplace listing sums up its aim in one line: "Find the attack paths in your code that matter, and fix them first." The emphasis falls on exploitable routes and on the order in which a team repairs them.